Mei, a freelance developer, is filling in the file that describes her Claude Code plugin. She is unsure which fields exist, how the paths she writes will be interpreted, and how little she can get away with including.

The file she is editing is `plugin.json`, the plugin manifest, and the document for her questions is manifest-reference.md. It is one of the reference files in the plugin-structure skill, which ships in the plugin-dev toolkit in anthropics/claude-plugins-official. The skill's README describes it as a complete `plugin.json` field reference with four parts:

- descriptions and examples of all fields
- path resolution rules
- validation guidelines
- minimal versus complete manifest examples

Mei can look up each field in the first part, settle her path question with the resolution rules, compare the minimal and complete manifests to choose a level of detail, and check her result against the validation guidelines.